**Test plan: expected Activity Feed events for a Claude Tag integration**

These cases exercise code that calls the Claude Tag API (beta, Claude Enterprise organizations only) and then checks the Activity Feed.

**Precondition.** The Compliance API must be on for the organization during the whole run. Changes made while it is off, or before it was first turned on, leave no record, so every positive case would fail.

| Action | Expected events |
| --- | --- |
| Set up a Slack channel | `ccr_agent_created` and `ccr_agent_slack_binding_created` |
| Set up a channel, receiving a channel setup error | The same pair, since the setup happened first |
| Add a domain entry to a Bundle | `ccr_agent_proxy_rule_created` |
| Change that domain entry | `ccr_agent_proxy_rule_updated` |
| Add a Bundle credential | `ccr_agent_proxy_credential_created` and `ccr_agent_proxy_rule_created` |
| Change the credential's hosts | `ccr_agent_proxy_credential_updated` and `ccr_agent_proxy_rule_updated` |
| Delete the credential | `ccr_agent_proxy_credential_deleted` and `ccr_agent_proxy_rule_deleted` |
| Remove a channel that has two Bundles attached | `ccr_agent_deleted`, with no event for each Bundle |
| Send a `GET` request | None |
| Send a request that changes nothing and carries no secret | None |
| Send a request that is refused before anything is stored | None |

**Notes for assertions.** The paired rows arise because a "proxy rule" covers the hosts and paths that get a credential as well as domain entries. In the removal case, both Bundles really are detached, so the code under test should mark them detached when it sees `ccr_agent_deleted` and should not wait for `ccr_agent_proxy_profile_unbound`. In the no-change case, keep secrets out of the request: one that sends a secret is an exception and is recorded even when it changes nothing.